Oskar's nightly job stores connector statistics for his Claude Enterprise organization, but connectors late in the alphabet never reach the database. The job makes a single request and saves whatever comes back.

Get Connector Usage (`GET /v1/organizations/analytics/connectors`, `read:analytics` scope) uses cursor-based pagination and sorts by connector name, so one response may be only the first part. The body has two top-level fields. `data` is the array of per-connector activity rows. `next_page` is an opaque cursor for the following page, and it is null once no more results exist. Abbreviated, a response looks like this:

```json
{
  "data": [
    { "connector_name": "connector_name", "distinct_user_count": 0 }
  ],
  "next_page": "next_page"
}
```

Oskar's job should save `data`, inspect `next_page`, and keep fetching with the cursor until that field is null. Because the cursor is opaque, his code should leave its contents unparsed and unmodified.